**Reordering and `defer_loading: true`: two safe cases**

Reordering tools and marking a tool `defer_loading: true` are two cases where the Claude API's preserved-thinking prefix check, the test that nothing before a `thinking` block changed, does not object. Sending the same definitions in another sequence breaks nothing on Claude Fable 5.1. A deferred tool is left out of the tool comparison, but only up to the moment something references it. Edits to a compared tool, and adding or removing a plain tool, still invalidate earlier thinking.